**My Claude Code mod's `ui.render` hook doesn't throw and returns right away, yet it's treated as failed. How is that a failure?**

Throwing and timing out are only two of the three ways a mod hook can fail. The third is returning a result of the wrong shape, and a `ui.render` hook whose tree doesn't validate falls under that.

Claude Code then applies the usual handling for a failed hook with no `.catch` handler. If the hook hadn't called `next`, it's skipped and the next handler runs in its place. If `next` had already resolved, that result stands. The session isn't broken either way, and one line names the mod, the event, and the reason.